Knowing what a large language model is able to do, and what lies beyond it, takes an accurate mental model. Claude Academy builds that model through next-token prediction, knowledge, working memory, steerability, and context limits. These subjects are taught in "AI capabilities and limitations", which appears under "Start here" in the AI Fluency collection.